**Q: Our shared script sets `model` in the heredoc and also passes `--model` to `ant beta:agents create`. It picks the right one on my laptop. Any reason to change it?**

Yes: remove one of the two. The rule in Anthropic's `ant` CLI for the Claude API that a flag beats the stdin body covers top-level scalar and array fields. `model` on this beta command is an object, and for objects the side that wins can depend on the `ant` version, so a colleague or CI runner on another release may get a different result. Set the object in the body or in flags, for example only as a flag:

```sh
ant beta:agents create --model '{id: claude-opus-5-6}' <<'YAML'
name: Research Agent
YAML
```